**Long request timeout set, still failing at 10 minutes**

*I gave my non-streaming Claude call 30 minutes through `option.WithRequestTimeout()`. It stops waiting well before that. What am I missing in the Go SDK?*

You're probably hitting a second limit. The Anthropic Go SDK's default HTTP client waits at most 10 minutes for the response headers, and setting a request timeout doesn't lift that. To wait longer, keep your timeout and also supply your own HTTP client through `option.WithHTTPClient()`. A plain `&http.Client{}` works:

```go
client := anthropic.NewClient(
	option.WithRequestTimeout(30*time.Minute),
	option.WithHTTPClient(&http.Client{}),
)
```

An idle connection can still be dropped by the network, so consider `client.Messages.NewStreaming()` for requests that run this long.